A developer at a logistics company, Tomás, inherited an automated Claude assistant from a colleague who left. He has its ID and needs to look at how it is set up, change it, and eventually retire it when a replacement ships. Anthropic's beta Agents API gives him one route for each step, all keyed on the agent's ID:

```
GET  /v1/agents/{agent_id}            Get Agent
POST /v1/agents/{agent_id}            Update Agent
POST /v1/agents/{agent_id}/archive    Archive Agent
```

Tomás replaces `{agent_id}` with the ID he has. A `GET` request retrieves the agent. An update uses `POST` on that same path, so the method distinguishes reading from changing. When the time comes to retire the assistant, he sends a `POST` request to the path with `/archive` appended.